**Q: Enabled `web_fetch` in Claude Managed Agents, put my sites in `allowed_domains`, environment networking is `limited`. One list or two?**

Two. When a web tool (`web_search` or `web_fetch`) is enabled and you know the sites ahead of time, they belong in that tool's `allowed_domains` in the agent config. Under `limited` networking, they also have to appear in the environment's `allowed_hosts`, because `limited` restricts the web tools to the hosts named there. If `allowed_hosts` lists no hosts, the web tools return no page or search result.

The second list has a side effect: a host added to `allowed_hosts` is opened to the sandbox as well, the container where the agent's tools execute. Add only the sites that the job needs to reach.